**How to add a language server to a Claude Code plugin**

An LSP server (a language server) supplies Claude with diagnostics and code navigation for one language. These steps use Go and the `gopls` server.

1. **Look for an existing plugin.** When an official code intelligence plugin already covers the language, install it instead of writing your own.

2. **Create `.lsp.json` at the plugin root.** Server names sit at the top level of the file, with no wrapper object around them:

```json
{
  "gopls": {
    "command": "gopls",
    "args": ["serve"],
    "extensionToLanguage": {
      ".go": "go"
    }
  }
}
```

   Put the binary's name in `command` and its arguments in `args`. List at least one extension in `extensionToLanguage`, and begin each with a `.`.

3. **Have users install the binary.** The plugin configures the connection only. Claude Code launches `command` by name from the user's `PATH`, so `gopls` has to be there already. Without it the server fails to start, and `claude --debug` logs `LSP server <name> failed to start`.

4. **Load the plugin.** Run `/reload-plugins` in a running session or start a new session.

5. **Check the file in `/plugin`.** A passing `claude plugin validate` run doesn't confirm this file, because an invalid `.lsp.json` passes that command. Open the **Errors** tab instead. A single invalid entry produces `Invalid LSP server config for ".lsp.json"`, and Claude Code skips the file.